Marek supports a small accounting office's Windows laptops, where PowerShell's execution policy was never changed from the default Restricted. He notices that a developer's Claude Code hook runs a `.ps1` script without complaint and wonders whether someone loosened the machine's settings.

Claude Code's default behavior explains it. When Claude Code spawns PowerShell for tool calls, hooks, and status line commands, it passes `-ExecutionPolicy Bypass`. That bypass applies at process scope, and it exists so that `.ps1` scripts and module imports work on default-Restricted Windows installs.

The bypass has a firm limit: it never overrides a Group Policy `MachinePolicy` or `UserPolicy`. If Marek sets the execution policy through Group Policy, that policy holds for Claude Code's PowerShell processes. To drop the bypass itself, he can set the environment variable `CLAUDE_CODE_POWERSHELL_RESPECT_EXECUTION_POLICY` to `1`.